**Organization settings > Connectors** (claude.ai/admin-settings/connectors) is where an Owner cleans up custom connectors during the response to a compromised MCP tunnel in Claude Enterprise. The Owner, meaning someone with the Owner or Primary Owner role, removes each custom connector that points at the compromised tunnel's domain. If that tunnel's connectors have already been removed, the step is skipped.